**Q: I keep seeing "Lumin" come up as something you can add to Claude. What is it?**

Lumin is a plugin listed on the Claude marketplace, at claude.com/marketplace/plugins/lumin. Its listing sums it up as "Contracts, templates, e-signatures and PDFs, all handled in Lumin from your Claude chat." Once you connect Lumin to Claude, you can create agreements, send them out for signature and track them through to completion, all from the chat. The listing page has an "Add to Claude" button, and it names the tools the plugin provides, which cover user and workspace information, files, templates, signature requests and agreements.